Seating charts for a wedding planning app nest guests inside tables inside rooms, with optional dietary notes on each guest. To convey that structure, the developer pasted sample JSON into the system prompt, far from the tool it described.

Claude's tool definitions have a place for such samples: the optional `input_examples` field, an array of valid input objects. It is particularly useful for complex tools with nested objects, optional parameters or format-sensitive inputs. The Claude API includes the examples in the prompt alongside the tool schema, so Claude sees concrete, well-formed calls next to the definition.

Being in the prompt, each example adds input tokens. One with a few flat values adds about 100, and one with nested objects adds about 200, so three nested seating samples come to roughly 600. Every example must be valid against `input_schema`, and a clear `description` remains the most important part of the definition.